**Once a rotation finishes, I normally disable the old key versions as cleanup. Fine to do that with the key Claude uses?**

Skip that cleanup step. For a customer-managed encryption key (CMEK) that Claude uses, keep the earlier key versions enabled after you rotate.

The rotation itself is entirely yours to run. You rotate the key material within the same key in your key management service (KMS), on whatever schedule you choose, and Claude needs no action from you. There is also nothing to undo afterward.

This applies only to new material inside the same key. Moving to a different key is a separate matter, and a workspace or organization that already uses CMEK can't switch to another key.